The model name `sonnet` in third-party (3P) Claude Desktop deployments changed meaning in v18.19841.1 (2026-12-01). With Vertex AI and Foundry, it came to mean Sonnet 5.5 instead of Sonnet 4.5. The exception is a deployment where an `inferenceModels` entry has `anthropicFamilyTier` set to `sonnet`; that entry should name a current Sonnet that the account serves. With Bedrock, `sonnet` still meant Sonnet 4.5.